The "Timeline" check is the second of four first checks in the On-Call Kit's fictional example reference for CI test failures, published by Anthropic in anthropics/oncall-kit. It determines when the failure rate moved, then lists everything that changed in the preceding 2 hours: deploys of CI-infrastructure services, config or flag changes, merges to the pipeline definitions, and runner-image updates. The file records where that information comes from in this line:

```
(sources: {{deploys}}, {{code}} — recent merges to ci/ paths)
```